**Q: What do I need set up before trying the Claude Agent SDK Simple Chat App demo? I'm new to this and don't want to get halfway and hit a wall.**

There are two prerequisites. The first is Node.js 18+, meaning version 18 or anything later. The second is credentials for the Claude Agent SDK, which you supply by setting an environment variable named `ANTHROPIC_API_KEY`.

Check your Node.js version first, then set `ANTHROPIC_API_KEY` in the environment where you plan to start the app. Once both are in place, the Simple Chat App (the `simple-chatapp` folder in `anthropics/claude-agent-sdk-demos`) is ready for `npm install` followed by `npm run dev`.